Recipe summaries in a meal-planning app read well, and users have no complaints about them. The developer's complaints are the bill and the wait on each response. She assumes the fix is a different model, and she would rather not redo her prompts for one.

Claude Platform offers a lever for this case: effort. The effort level trades intelligence for latency and cost within a single model, and it is chosen for each request. When costs are too high and quality is fine, Anthropic's advice is to try lower effort on the model already in use.

Lower effort is a real tradeoff. On Anthropic's internal coding benchmark, Claude Opus 5.5 at `low` cost 62% less than at `medium`, its default, and passed 9.1 percentage points fewer attempts. She should lower effort, check her own summaries, and keep the setting if they hold up.